# Decision guide: STS token or EKS projected token for the Claude API

AWS workloads have two ways to obtain the identity token that Claude API Workload Identity Federation exchanges for access. Where the code runs decides most of the choice.

**Choose STS `GetWebIdentityToken` for Lambda, EC2 or ECS, or for one integration that also covers EKS.** It is the recommended path and works wherever AWS credentials are present. Your code calls the operation with the audience `https://api.anthropic.com` and gives the result to the federation credentials of the Anthropic SDK. When the SDK option accepts a token provider, each refresh triggers a new STS call. The option's name depends on the language:

| SDK language | Option that supplies the identity token |
|---|---|
| Python | `identity_token_provider` |
| TypeScript | `identityTokenProvider` |
| PHP | `identityProvider` |
| C# | `IdentityTokenProvider` |
| Go | `option.WithFederationTokenProvider()` |
| Java | `IdentityTokenConfig` |
| Rust | `.identity_token()` |

**Consider the projected service-account token when the workload is an EKS pod.** Kubernetes writes an OIDC-compatible token into the pod, and the Anthropic SDK reads it from a file path, so no STS call is needed. AWS configuration is two steps shorter than on the STS path. The mechanism is the one used for Workload Identity Federation with Kubernetes generally.

The projected path has limits to check first. It functions only inside a pod, so a Lambda function or a process running directly on EC2 can't use it. It also adds two prerequisites: the EKS cluster needs an IAM OIDC provider enabled, and you need `kubectl` access to that cluster. If either is unavailable, an EKS workload with AWS credentials can still take the STS path.